IdP-initiated login, where sign-in starts from the Identity Provider (IdP), is not currently supported for Claude Console organizations that share single sign-on settings with a Team or Enterprise plan organization. Users who try it are redirected to claude.ai. The workaround, if the IdP makes it possible, is to create a bookmark called "Claude Console" that links to platform.claude.com/login?sso=true. That link redirects users to Console for SP-initiated login.